**Decision guide: choosing a TestDino project under the testdino-health skill**

The testdino-health skill in the TestDino plugin gives Claude rules for settling which TestDino organization and project a conversation is about. A project is identified by its `projectId`, and `health` is the TestDino tool that the skill relies on for finding it. The rules can be followed as four questions.

**Is the project context ambiguous?** If it is, the skill says `health` always comes first, ahead of every other TestDino tool.

**Is a project-specific action requested while `projectId` is unknown?** Then `health` is again the starting point, and the requested action follows it.

**Does the `health` response settle the target?** Claude is told to read the response and pull the correct organization and project out of it. When that resolves the matter, no question goes to the user. The skill's wording is: "After `health`, ask the user which organization or project they want only if the correct target is still ambiguous." The question therefore comes after the tool call and depends on doubt remaining.

**Has a `projectId` already been chosen?** The skill instructs Claude to keep using that value for the remainder of the conversation.

| Situation | What the skill tells Claude to do |
|---|---|
| Project context is ambiguous | Call `health` before any other TestDino tool |
| `projectId` is unknown | Start with `health`, then do the project-specific action |
| Response makes the target clear | Extract the organization and project |
| Target is still ambiguous after `health` | Ask the user which organization or project they want |
| `projectId` has been chosen | Reuse it for the rest of the conversation |